A weather modeling group hosts its own worker, the process that serves its agent's self-hosted sandbox, on a Google Cloud machine. Tool calls run right beside the worker, with the same view of the host and the network. The team has confirmations on its destructive tools and considers the setup safe.

In Claude Managed Agents with async tools, a beta under the `managed-agents-2026-04-01` header, the agent calls tools from scripts, and a script can act with any credential that its calls can use. A script whose calls can use a self-hosted worker's AWS or Google Cloud credentials can confirm its own call, so the confirmation no longer depends on a person.

The fix is isolation. Run tool calls where they can't reach the worker's cloud credentials, and where they can't reach the cloud metadata server either. Hiding credential files alone isn't enough while that server is reachable.